Patrons of a public library chat with Claude, which reaches the catalog through an MCP server, a set of tools Claude can call. Dana, the developer, described the search tool as "Search the catalog." Claude now calls it for questions about overdue fines and assumes that every result is on the shelf.

Claude reads each tool's description to decide which tool, if any, can help, and a good description tells it three things. The first is what the tool does: the job it performs. The second is when to use it: the situations where it is the right choice, and the ones where Claude should use another tool or none. The third is what it can't do: limits Claude can't see for itself, such as information the tool doesn't return. Dana should add that fine questions need a different tool and that results omit shelf availability.